Tomás teaches a programming course and is handing a Linux machine account back to his department. He wants the AI tooling gone and wonders which folder to delete, and whether his past conversations go with it.

He used Claude Desktop's SSH sessions, which install Claude Code and a helper program, `server`, in `~/.claude/remote/` on a Linux or macOS remote machine. Deleting that folder is the last step of removing the programs for one user. Before it, Tomás quits Desktop on each computer he connects from, ends the Claude Code processes, ends the `server` processes, and ends any programs that Claude Code left in the background. Then he deletes `~/.claude/remote/`.

That removes the installed files only. Claude Code's data in `~/.claude/`, such as session transcripts, stays, and removing it is a separate step that he takes only if he wants the data gone too.